**Q: Anthropic already approved us for customer-owned storage. Why would attaching the bucket to a workspace return `approval_required`?**

That code concerns a different approval. In Enterprise Frontier Safeguards (beta), the Admin API attach request for External Storage can return `approval_required`, which relates to Anthropic's approval to turn off Anthropic Human Review. Getting that approval is covered in "Set up Enterprise Frontier Safeguards on Claude Platform".

The errors about approval of customer-owned storage itself have other codes. A 400 with `grant_required` means the approval doesn't cover the workspace, and a 503 with `authorization_check_unavailable` means the approval couldn't be checked at that moment.